Months ago, Kenji wrote two Python helpers for his tutoring app that wrap a string into a message for Claude on Amazon Bedrock. Now that Claude can call tools, its replies arrive as lists of content parts (a text part plus a `toolUse` part), and his helpers have no way to store a list.

An `isinstance(content, str)` check lets each helper handle both forms. A string gets wrapped as `[{"text": content}]`, and anything else is appended as is.

```python
def add_user_message(messages, content):
    if isinstance(content, str):
        user_message = {"role": "user", "content": [{"text": content}]}
    else:
        user_message = {"role": "user", "content": content}
    messages.append(user_message)

def add_assistant_message(messages, content):
    if isinstance(content, str):
        assistant_message = {"role": "assistant", "content": [{"text": content}]}
    else:
        assistant_message = {"role": "assistant", "content": content}
    messages.append(assistant_message)
```

His older calls with plain text keep working, and multi-part replies enter the history intact.